Suppose a developer uploads a sales spreadsheet, Claude runs code against it, and the run yields a summary table. The spreadsheet counts as an uploaded file, whatever the run leaves behind counts as execution artifacts, and the table is an output. All three kinds of data are subject to the same limit: retention for up to 30 days. The rule comes from the code execution tool, which runs code in server-side sandbox containers and applies this period to all data processed inside the container environment.